An expense tracker built in Python sends Claude a schema in which Pydantic's `ge` and `decimal_places` appear on the amount field. The request goes through, but a negative amount shows up in a report. After a refactor places the same keyword beside a `$ref`, requests start failing.

Both symptoms follow from one rule of Claude structured outputs. It covers these nonstandard keywords:

- `example`
- Pydantic's `ge`, `gt`, `le` and `lt`
- Pydantic's `multiple_of`, `max_digits` and `decimal_places`

They return a 400 error only on an object or next to `anyOf` or `$ref`. In any other position the API accepts them without enforcing them. The tracker should remove them from the three positions that fail, and validate the amount's range and decimal places in its own code after Claude replies.